How a client judges a reviewer's care can depend on the shape of the markup. Small, targeted edits lead the client to trust that the document was read closely, while a clause replaced wholesale leaves the client unsure whether it was read in the first place. That claim is made by nda-review, the NDA triage skill in Anthropic's commercial-legal plugin, in support of its direction that Claude prefer surgical redlines.